**Our side project is on the Build tier and $1,000 a month is far more than we'd ever want to pay for the Claude API. Where's the knob for a smaller ceiling?**

It's in the Claude Console. Open Spend limits at `platform.claude.com/spending/spend-limits`, find your organization's **Monthly spend limit**, and click the button beside it, labeled either **Adjust limit** or **Set limit**. Type the amount you want, for example $200.

The $1,000 figure is the Build tier's monthly spend cap, the most your organization can spend on the API in a calendar month. A limit you set yourself sits below that cap to keep costs under control. Your value can't exceed the current tier's cap, so this setting can't be used to raise your ceiling.